**How do Claude API spans end up inside my own PHP trace?**

*My PHP service already produces OpenTelemetry traces. I'd like the Claude API's spans to hang under my operations so that one trace tells the whole story. What links them together when I use the Anthropic PHP SDK?*

Call the SDK from inside one of your own spans. In practice, you start a span, activate it, and make the Anthropic SDK call while it is active. The result nests three levels deep:

1. Your span is the outermost one.
2. The SDK span sits inside your span.
3. The API span sits inside the SDK span.

If your span is named `summarize_issues` and the SDK call happens while it is active, `summarize_issues` contains the SDK span, and that SDK span contains the API span. In PHP, `$span->activate()` is the call that makes your span the active one.